The `create_stream()` method, reached through `client.messages()` in the Claude API Rust SDK, opens a streaming request to Claude. It takes the request parameters as its argument and is the streaming counterpart of `create()`, the non-streaming call. The response arrives as a series of events that the program reads one at a time.

```rust
let mut stream = client.messages().create_stream(params).accumulate().await?;
```

Here `params` holds the request parameters. The `accumulate()` step before `.await` tells the stream to assemble the final message as well. Once such a stream has started, the SDK does not retry it.